A mobile carrier's agent activates SIM cards through the carrier's own function. During a deploy, the client process restarted halfway through an activation, lost track of it and activated a second card for the same customer. The code was based on Anthropic's "Reference: Custom Tool Loop" sample for Python and TypeScript.

That sample works with async tools in Claude Managed Agents, but it keeps no record of calls. Unless the tools are safe to repeat, the client has to add one, since the same call can be listed by several idle events. Two writes are needed, both to storage that outlives the client:

1. The call's event ID, saved before the tool starts.
2. The call's result, saved before it is sent as `user.custom_tool_result`.

After a restart, a saved ID shows that the activation was already started, and a saved result is still available to send.